**Share links, PNG exports and comments for Lucid documents in Claude**

Sharing a Lucid document by link is handled by `lucid_create_document_share_link`, and exporting one as a PNG image by `lucid_export_document_as_PNG`. An item's image is fetched with `lucid_fetch_item_image`. For discussion on a document, `list_document_threads` lists the threads and `list_document_thread_comments` lists a thread's comments. All five tools reach Claude through the Lucid connector in the Claude marketplace.